A smart-home device maker's verification job feeds every response into a plain-text parser and retries all failures immediately. One night it choked on unexpected JSON, then hammered the server until it was throttled.

Error handling for the Access Transparency transparency log (beta) should begin with the status code. Every endpoint, including those returning text or binary data, reports errors in the standard Compliance API JSON error envelope. A `401` means the key is invalid, deactivated or expired, and a `403` means it lacks the required scope, `read:compliance_activities`. A `503` signals that the log is temporarily unavailable, so the job should retry with backoff.

For `429`, the job should honor `retry-after`. These endpoints share the Compliance API's rate limit for each parent organization, so aggressive retries draw on the same allowance as other Compliance API traffic under that parent.